A backend developer's release has failed, and she is combing her own commits for a bug she cannot find.

Anthropic's On-Call Kit, in its example deploy-rollout triage reference, suggests two checks for her. First, separate "our change is bad" from "the deploy machinery is bad" by looking at the deploy system's own error rate and queue, not just her service's. The example query, where `{{metrics}}` is a placeholder for the team's metrics tool, reads:

```
(query: {{metrics}} → deploy.pipeline.state, deploy.queue.age)
```

Second, pull the full log of one representative failed deploy from the log store instead of trusting the summary line. The reference gives the reason: deploy "failures" are frequently admission/policy rejections or quota errors masquerading as code problems. Her commits may not be at fault at all.